**Telling whether an External Storage removal is under way**

Once a delete has begun removing External Storage, there is no way to undo it. The storage can no longer be attached, and issuing another delete completes the removal. The Anthropic Terraform provider signals this condition with a Boolean that turns true at that point: `removal_started`, located in the `draining` block of `status` on items from the `anthropic_beta_external_storages` data source.